An empty `data` array is a valid answer when you query the Compliance API Activity Feed for Security posture activities. The feed contains only changes made since it began recording these activities for the organization, so it has none until an attestation, a person's recorded statement about a security control, is made or changed. To investigate, check that the organization has these activities, have someone attest to a control, and repeat the request after a while.